The head of IT at a retailer faced pressure to replace the order system that the whole business ran on, but her team had never done a migration and leadership was wary of funding a large one. Anthropic's Code Modernization Playbook suggests that development teams might begin elsewhere: refactoring non-critical modules, or migrating systems that have fewer dependencies. Working iteratively this way builds confidence and experience, and it lets the organization learn and refine its modernization practices before it touches core business systems. The playbook points to a second benefit that speaks to her funding problem. Early projects that succeed build organizational support and supply concrete examples of delivered value, which justify larger investments.